**Worked example: a plugin that lost components after a Claude Code update**

A maintainer last tested a plugin on a Claude Code build older than v2.1.207. On a current build, three components no longer load. Each failure traces to a check that the older build didn't perform.

*The monitor.* Its command included a plugin option placeholder, and Claude Code now reports:

```text
Monitor "deploy-status" from plugin deploy-tools references ${user_config.*} in its command.
```

Before v2.1.207, a `${user_config.KEY}` reference in a hook, monitor, or MCP `headersHelper` shell command was substituted into that command. Monitor commands can't safely carry the placeholder, because a shell would receive the value. The maintainer deletes the reference and has the monitor script read the value from a config file.

*The command outside the plugin.* The marketplace entry declared a `commands` path that pointed out of the plugin directory. Before v2.1.251, Claude Code loaded such a path. A path that leaves the plugin as written, such as `../shared-utils`, is now rejected with `path escapes plugin directory`.

*The linked command.* The path `./commands/deploy.md` looks internal but is a symlink. Before v2.1.257, the check on paths a plugin declares considered only how the path was spelled, not where a link led. Claude Code now rejects a symlink that leads outside the plugin unless the marketplace symlink rules permit it, and it shows the destination:

```text
commands path escapes plugin directory: ./commands/deploy.md — it resolves to /home/user/shared/deploy.md, outside the plugin directory
```

The maintainer moves the first file into the plugin behind a `./` path and replaces the symlink with a copy.